A Claude Cowork project that was created from a folder on the user's computer moves to the user's Claude account automatically, with no manual step. The move doesn't include the folder's contents: the files themselves aren't uploaded. Claude reaches files in a connected folder through Claude Desktop, and only while that app is open on the computer.